**Q: I spotted something called Bloomberg Law while browsing the Claude marketplace. What is it, and what does it actually hook Claude up to?**

Bloomberg Law is a plugin listed in the Claude marketplace under the tagline "Legal intelligence powered by Bloomberg AI." It connects Claude to Bloomberg Law MCP, and through that connection Claude reaches a collection of federal and state court dockets, a docket being a court's record of a case and its filings. The listing carries an "Add to Claude" button and names the plugin's tools, which cover docket search, retrieval of docket details and filing information, and monitoring of matters with alerts and tracks.